**Q: How do I get Claude's words onto stdout from a Go response? There seems to be a list of things in there.**

That list is `response.Content`. When `client.Messages.New` in the Claude API Go SDK returns, the model's output arrives as a series of content blocks in that field. Calling `AsAny()` on a block gives you its concrete type, which a Go type switch can then match. Text lives in blocks of type `anthropic.TextBlock`, in the `Text` field:

```go
for _, block := range response.Content {
    switch variant := block.AsAny().(type) {
    case anthropic.TextBlock:
        fmt.Println(variant.Text)
    }
}
```

With `anthropic.TextBlock` as the only case, the loop prints text blocks and passes over any block of another type.